A bakery's end-of-day program is an ordinary Rust `fn main()` that reads orders and prints totals. Its author wants Claude to add a one-line prep note and goes looking for a call that simply blocks until the answer arrives.

Anthropic's Rust SDK, which is in beta, has no such call: it is async only. The project adds tokio next to it, with two features enabled:

```bash
cargo add anthropic
cargo add tokio --features macros,rt-multi-thread
```

`main` then becomes an async function that returns `anthropic::Result<()>` and finishes with `Ok(())`:

```rust
use anthropic::Client;
use anthropic::types::messages::{MessageCreateParams, MessageParam};

#[tokio::main]
async fn main() -> anthropic::Result<()> {
    let client = Client::from_env()?;
    let params = MessageCreateParams::new(
        "claude-opus-5-6",
        [MessageParam::user("Write a prep note for 40 rye loaves.")],
        16000, // max_tokens
    );
    let message = client.messages().create(&params).await?;
    println!("{}", message.text());
    Ok(())
}
```

The request to `claude-opus-5-6` is awaited inside that function, and `?` passes any error upward.